**Q: Am I right that Qodo Skills only matters once a pull request is open, as a way to handle review comments?**

That covers only half of it. The Qodo Skills plugin connects Claude Code to the Qodo platform and, according to its marketplace listing, brings "shift-left code review capabilities" into the development workflow, meaning that review happens earlier in the process. One part works before you commit: you can fetch repository-specific coding rules and enforce them on your code. The other part is the one you had in mind: you can resolve issues from Qodo's pull request (PR) reviews directly from your terminal. So the plugin is active both ahead of the commit and after Qodo has reviewed an open PR.